Two developers at a city planning office have tried an AI coding tool once, and their manager must now work out how a single trial becomes something the office runs in an organized way. He also wonders whether any guidance will cover the cloud platform his office uses.

Anthropic's webinar "Best Practices for Government: Expanding Claude Across Your Department", scheduled for January 20, 2027, addressed that stretch of work in its description. Anthropic called it a practical walkthrough of a clear path "from first test to managed rollout" for two products, Claude Code and Claude Desktop. Three platforms were named: Amazon Bedrock, Google Cloud's Agent Platform and Microsoft Foundry. If the planning office reaches Claude through any one of the three, the walkthrough as described applies to it, beginning with the first test and ending with a rollout that the department manages.